**Inputs and outputs of restock's first step? And who does the math?**

Step 1 of the `restock` skill in Anthropic's Small Business plugin invokes another skill, `inventory-planner`. It takes in sales history and stock on hand, from Shopify, Square, or NetSuite, or from an uploaded CSV of both. It returns 7-day and 28-day sales velocity for each item, conservative stockout dates, a sized 60-day reorder with dollar costs, and a separate list of slow movers. All of the math belongs to `inventory-planner`: the two velocity windows, the distortion handling, the lead-time comparison, and the seasonality rule. The `restock` skill tells Claude not to redo any of those calculations itself.